A reading in ASM JSON often bundles a number with its unit, and a flat table has to split the two:

```json
"viable-cell-density": {"value": 2500000, "unit": "(cell/mL)"}
```

Here `2500000` goes to `viable_cell_density`, the key with hyphens turned into underscores, and `(cell/mL)` goes to `viable_cell_density_unit`. The unit column is written only if a `unit` key exists. Fields that are not dicts with a `value` key are copied as is under the converted name. This handling of the "value datum pattern" belongs to `flatten_asm` in the flattening guide of the bio-research plugin's instrument-data-to-allotrope skill (anthropics/knowledge-work-plugins).